A former film student now making customer-testimonial ads for a coffee brand asks which camera habits would make a creator-style clip look staged.

The QuickDesign CLI skill (the `quickdesign` skill in anthropics/claude-plugins-community) names four wrong defaults that Claude should avoid in UGC video:

- going from a mid-shot in segment 1 to over-shoulder in segment 2 to a close-up in segment 3
- "Push in slowly on the speaker"
- "Cut to product close-up on the punchline"
- using a different angle of the same person in each segment reference made with `nano-banana-2`, the image edit model

According to the skill, these produce a "shot-by-Director-of-Photography" feel that destroys UGC authenticity. Claude's default is the same source frame, or a near-identical angle and lighting, across all segments, with multi-angle work reserved for users who explicitly request it.